**`list_amount` holds the list price, whoever pays**

`list_amount` on the cost endpoint of the Usage and Cost Analytics API gives a request's list price, whether you or your Linked billing customer paid. Its companion field, `amount`, depends on the payer. For a request that you pay for, `amount` is its cost, measured the same way as **Your spend** in the Claude Console. For a request that the customer pays for, `amount` is 0. Linked billing is part of Claude Platform OAuth, a Beta Service.